**Performance timing telemetry route in Claude Desktop v2.7032.0**

Performance timing telemetry, a part of essential telemetry in third-party (3P) deployments of Claude Desktop, changed its route in v2.7032.0 (2026-09-22). It began going to `claude.ai` first instead of straight to Datadog, so essential telemetry also needs `claude.ai`. Most configurations already have that host on their network requirements list, under auto-updates or nonessential telemetry. A configuration that sets `updateViaUpdatesHost` or `disableAutoUpdates` together with `disableNonessentialTelemetry` lists it under essential telemetry. Datadog's intake hosts stay on the list as the fallback route.